A Claude Managed Agents agent saved without an effort level still reports one, because the per-model default is filled in at save time. The level controls how hard Claude works on each inference call, and there are five: `low`, `medium`, `high`, `xhigh` and `max`. Terraform's public beta Anthropic provider represents each as a nested attribute rather than a plain string, under `items.model.effort` in the `anthropic_beta_agents` data source.

```hcl
data.anthropic_beta_agents.agents.items[0].model.effort.xhigh
```